Amara prepares a chart of Claude project activity by department. When she adds up the department bars, the total exceeds the figure for the whole organization, and she suspects a bug.

She is using `group_by[]=rbac_group_id` on Get Project Usage, the beta Claude API endpoint `GET /v1/organizations/analytics/projects` (Claude Enterprise plan, `read:analytics` key scope, new projects experience). Grouping by RBAC group attributes a user to every group they held at any point during each covered UTC day. The rows are therefore not an exclusive partition and can sum above org-level totals, so she should not present them as shares of a whole.

The other supported dimension is `user_id`: `group_by[]=user_id` breaks projects out per member. Grouped rows carry the requested dimension values as additional fields and paginate through `next_page` like ungrouped responses. The parameter takes at most 100 entries, and an unsupported dimension returns 400.